**The baseline for my Claude app just finished, and train averages far below test, more than noise explains. I drew the split randomly, so can I start the loop?**

Not yet. Re-draw the split first. The baseline is the unmodified app run across the full eval set, and afterwards the mean on train (cases the analyzer reads to propose changes) should agree within noise with the mean on test (cases it never opens). Drawing at random doesn't excuse you from this check.

When the means disagree, draw again at random, stratified by `tags[0]` and never by baseline score, and do it before round 1 of hill-climbing. Timing matters here: once the case IDs are recorded in `_state.json` and the split is fixed, it doesn't change.